Beatriz is building a month-end reporting agent for a chain of bakeries. It has to work with spreadsheets and follow the house report format, which her team already packaged as its own skill. So far she has pasted those instructions into the system prompt.

The optional `skills` array in Claude Managed Agents (beta) makes skills available to the agent. An Anthropic-managed skill uses `type: "anthropic"` and a `skill_id` of 1–64 characters, such as `"xlsx"`; an optional `version` pins it, and omitting that gives the latest. A user-created skill uses `type: "custom"` with its own `skill_id`.

```json
{
  "model": "claude-opus-5-5",
  "name": "Month-end reporter",
  "skills": [
    {"type": "anthropic", "skill_id": "xlsx"},
    {"type": "custom", "skill_id": "skill_01XJ5..."}
  ]
}
```

She substitutes the full tagged ID of her custom skill, then sends `POST /v1/agents` with `anthropic-beta: managed-agents-2026-04-01`.